**Briefing for design reviewers: four errors a finished table can hide**

A weighted trade-study table can look complete and still be wrong. The trade-study-report skill in the Claude for Manufacturing plugin gives Claude a rule against each of four such errors.

**A criterion scored backward.** When a cost criterion is set up so that a higher number wins, every cell is populated, every total computes and the ranking is internally consistent, yet the table recommends the most expensive option with full confidence. The arithmetic gives no signal. Only a comparison of the stated direction with what was actually computed exposes the mistake. The skill traces this failure to a scoring convention entered backward in a spreadsheet cell and never checked again, and not to confusion over which direction is right.

**A guess in an empty cell.** Once an imputed value enters the table, it is indistinguishable from a real score and is weighted and ranked exactly like one. Claude is therefore told never to impute. A missing score is a gap rather than a zero, and the report names the option and the criterion concerned.

**Quietly rescaled weights.** Criterion weights must sum to 100. A total such as 94 or 108 is either a typo or an intentional statement that something was left out, and rescaling it silently picks an answer nobody requested. Claude's instruction is to report the total, stop and ask.

**Opinion dressed as analysis.** A score that rests on an engineer's judgment is valid input when it is explicitly marked as judgment. Presented as if it came from analysis, the same score is no longer legitimate.